**Stock Performance in the S&P Global equity research tear sheet**

Stock Performance is a period return table on the S&P Global equity research tear sheet:

| Period | Return |
|---|---|
| 1 Month | |
| 3 Month | |
| YTD | |
| 1 Year | |

The tear-sheet skill marks it "cut first". It regards the table as having low analytical value for equity research analysts and says to remove it before anything else.